**Q: Which feature flag platforms can the Confidence plugin for Claude Code migrate from?**

The plugin's listing in the Claude plugin marketplace names four: PostHog, Eppo, Statsig and Optimizely. The Confidence plugin includes dedicated migration skills for these platforms, and their purpose is to move feature flags from the other platform to Spotify Confidence. Each of the four has a matching slash command in Claude Code, such as `/confidence:migrate-eppo` for Eppo or `/confidence:migrate-optimizely` for Optimizely. Whichever platform you start from, the migration follows the same three steps: plan flags, plan code changes, then execute.